**Q: Our finance team thinks in euros, but I gather the budget on an Anthropic Terraform deployment only takes US dollars for now. Have I got that right?**

You have. On the `anthropic_beta_deployment` resource, `budget.limit.max_list_cost.currency` is a required string holding an uppercase ISO-4217 currency code, and "USD" is the only currency currently supported. The accepted set is closed, so a code being valid under ISO-4217 is not enough, and the set grows only when a new currency is priced. The field sits beside `amount`, which is expressed in minor units of that currency, so the following caps a session's list cost at $5:

```terraform
max_list_cost = {
  amount   = "500"
  currency = "USD"
}
```